Before rolling Claude out to every Slack channel, the head of IT at a publishing company needs a cost estimate. He has been guessing in a spreadsheet how many questions each department might ask.

Measured numbers are available instead. Claude Tag, the Slack product for Team and Enterprise plans, bills channel work by usage, so the way to learn the cost is a pilot. An Owner sets a spend limit, which caps how much of the organization's funded usage balance Claude Tag can use each billing period, and the pilot teams work normally. Meanwhile he watches the usage page in admin settings:

https://claude.ai/admin-settings/usage/claude-tag

That page shows a per-channel breakdown, so he can compare what the editorial channel uses with what the support channel uses and base his estimate on observed spending.